**An inventory script that trusts the wrong field**

A script that marks plugin versions as `contained` whenever they list zero components will misjudge some of them. A version declaring only app settings, a workflow, a monitor, or an LSP server shows nothing in `components`, yet it is `privileged`, and another declaration can even make a version with an empty list `remote`. The Claude Enterprise Plugins API field that accounts for all of a version's declarations, listed or not, is `reach`.